**Before resuming a paused Claude turn, I'd like to tidy up the finished blocks and add one more beta header. Harmless?**

Leave both alone. In the Resumable Messages beta of the Claude API (header `resumption-2026-10-08`), the request that resumes a turn must keep the complete blocks, the beta headers and the user profile the same. That also goes for every field outside the changeable set: `max_tokens`, `stream`, `server_timeout_minutes`, `service_tier`, `thread`, `thinking.block_binding`, the authorization tokens in `mcp_servers`, and `cache_control` (apart from its top-level value on a thread continue request).

The exceptions are the latest `container` ID and the specific changes documented for combining Resumable Messages with other features and with refusals and fallback.